**How do I read the sign-ins and sign-outs for one specific organization from the Compliance API?**

Call the Activity Feed (`GET https://api.anthropic.com/v1/compliance/activities`) with a key that is restricted to that organization. The filter that looks like the obvious choice, `organization_ids[]`, is the wrong tool for this job: a request filtered by `organization_ids[]` does not return activities that belong to an account. So there are two ways to focus on an organization, the query filter and the restricted key, and for sign-ins and sign-outs you want the restricted key. That key still needs the `read:compliance_activities` scope.